To report streaming failures in a way that tells them apart, a Python program on the Claude API wraps the whole streaming operation, from opening the stream through reading its text, in one `try`. A lost connection is handled first, rate limiting next, and remaining API errors at the end. The matching SDK classes are `anthropic.APIConnectionError`, `anthropic.RateLimitError` and `anthropic.APIStatusError`.

```python
try:
    with client.messages.stream(
        model="claude-opus-5-6",
        max_tokens=64000,
        messages=[{"role": "user", "content": "Hello"}]
    ) as stream:
        for text in stream.text_stream:
            print(text, end="", flush=True)
except anthropic.APIConnectionError:
    print("\nThe connection was lost. Retry.")
except anthropic.RateLimitError:
    print("\nRate limited. Wait, then retry.")
except anthropic.APIStatusError as e:
    print(f"\nAPI error: {e.status_code}")
```